Claude Tag, the Slack integration in beta on Team and Enterprise plans, gives Claude different capabilities depending on the surface. In direct messages and the AI assistant panel, Claude has whatever you have enabled in your own Claude account, such as web search and your connected tools. Channel tagging follows another model: Claude acts under your organization's identity and uses the tools and access that an admin configured for that channel.